Access Transparency, the Claude Platform capability that records human access to an organization's data by Anthropic personnel, is enabled for a whole organization by request. The organization contacts its Anthropic account representative. Anthropic then confirms that the organization meets the eligibility criteria and enables the capability at the organization level. After that, `anthropic_access` activities appear in the organization's Compliance API Activity Feed.